**Q: Three channel lookups, three outcomes: one record, an empty list, and a 404. Same code each time. What is the Claude Tag API telling me?**

Assuming that you sent List Slack Channels both `slack_workspace_id` and `slack_channel_id`, each result has a defined meaning in this beta API for Claude Enterprise organizations:

- **One record:** the channel is set up, so Claude Tag holds settings for it.
- **Empty list:** nothing is set up under those IDs. A channel shared with a whole Enterprise Grid might be stored under the Grid's ID, so consider that before concluding that no record exists.
- **`404`:** the workspace isn't yours, or it's a Grid workspace that isn't set up.

List Slack Workspaces filtered by `slack_workspace_id` gives the same three kinds of result.